**`plugin_ids` and its size limit**

`plugin_ids` may hold at most 200 distinct IDs in a request that adds a plugin to a Bundle through the Claude Tag API, which is in beta for Claude Enterprise organizations only. A longer list fails with `plugin_limit_exceeded`:

```text
plugin_ids: must hold at most 200 distinct entries when it adds one
```

Cut the list to 200 or fewer. Like every plugin error, this one has status `400` and comes from a request that adds a plugin.